A junior engineer at an energy company has just set up trace export and wants to know whether anything has reached the collector yet.

The `anthropic_beta_telemetry_destination` resource, which defines an OpenTelemetry destination in the Anthropic Terraform provider (public beta), answers through `delivery_health.traces`. That attribute reports the most recent results of span deliveries in three read-only strings. `last_error` is a message that describes the most recent failed delivery, and `last_error_at` is the time of that failure. `last_success_at` is the time of the most recent successful delivery.

A `null` value tells her something too. `last_error` and `last_error_at` are `null` until a delivery first fails, and `last_success_at` is `null` until a delivery succeeds. If she sees a time in `last_success_at`, at least one delivery has reached the destination.